# How to estimate per-task cost for an agent on Claude Managed Agents

These steps use Anthropic's runs of Chartography, a chart-reading benchmark, as reference points.

1. **Start from the model and effort level.** At `low` effort, one chart cost about $0.03 USD with Claude Opus 5.5 (score 68.7), $0.15 USD with Claude Fable 5.1 (62.5) and $0.16 USD with Claude Opus 5 (49). Weigh quality too: Fable 5.1 at `high`, its default, had a mean score of 80.0.

2. **Decide whether sessions start on a warm cache.** If another session of the same agent ran within the previous 5 minutes, the first request of a new session reads the shared system prompt and tools from the prompt cache. The prices in step 1 assume that routine use. A chart run on its own added about $0.03 USD on Opus 5 or Opus 5.5 and about $0.12 USD on Fable 5.1. For Opus 5.5 at `low`, that roughly doubles the figure.

3. **Add advisor calls, if any.** An advisor is a second model that the working model, the executor, can consult. Frequent consults are expensive. A low-effort Opus 5 executor that called a Fable 5.1 advisor on 88% of charts came to $0.47 USD each and scored 65.0. That was about 1.8 times the cost of Fable 5.1 alone at `medium`, whose 67.5 was equal within run-to-run noise.

4. **Account for sandbox time separately.** None of these prices includes it. In the August 2026 runs, which used the standard cloud sandbox, it added under 1%.

5. **Replace the reference numbers with your own.** They describe chart reading, so run a sample of your tasks and price its recorded usage.